During a certificate authority (CA) replacement on a Claude Enterprise MCP tunnel, a developer at a sports ticketing company deletes the setup-created CA, runs setup and sees an error. She tries a request, Claude still reaches the ticketing backend, and she is tempted to call the error harmless.

Working traffic proves little at this point. After a failed setup, the proxy goes on serving the certificate it already has, right up to that certificate's expiry. The daily renewal stays silent about the problem until 30 days before that date. With the stored CA deleted, nothing can renew the server certificate until setup passes.

The right response is to stop, correct the setup error and run setup again before taking any later step. On Docker Compose, she knows it passed when the log ends with `init completed successfully`.